`/ip-legal:cease-desist`, a skill in the ip-legal plugin of Anthropic's claude-for-legal repository, links its two modes when an incoming cease-and-desist letter calls for a firm answer. If the receive-mode outcome is to respond firmly, the skill tells Claude to hand off to send mode, with context pre-populated as a response letter:

```
/ip-legal:cease-desist --send
```

That hand-off triggers the send-mode gate anew. The gate is the check that runs in send mode before any final draft is written to disk.